**Q: I `@`-mentioned an Excel spreadsheet in Claude Code, so Claude has its contents now, right?**

It has only the path. Claude Code's Read tool refuses any file whose extension it treats as binary, such as `.xlsx`, `.parquet`, `.heic`, or `.zip`. When you `@`-mention a file that Read refuses, Claude receives the file's path but not its contents.

The data can still be reached another way. When Read refuses a file, its error points Claude to a different method for that format, such as a skill for the file type (a skill is a reusable prompt-based workflow) or a shell command. The mention tells Claude where your spreadsheet is, and one of those routes has to do the actual reading.